Text and light backgrounds share one color, Cream (`#f1faee`), while the primary background takes a different one, Deep Navy (`#1a2332`). This pairing belongs to Ocean Depths, a theme in Anthropic's theme-factory skill. The assignments are written in `skills/theme-factory/themes/ocean-depths.md` in the anthropics/skills GitHub repository, where Deep Navy is labeled "Primary background color" and is listed first in the four-color palette, with Cream listed last.